The welcome-email template for a fleet-maintenance assistant has an empty slot labeled "identity check link." The developer filling it in has just flagged a trucking company as eligible in the Claude Console and noticed a URL to https://portal.anthropic.com on the screen. Should it go into the email?

No, the slot can be removed for these customers. With Enterprise Frontier Safeguards (EFS), when a platform marks a customer as eligible, Anthropic accepts that mark in place of its own verification. On Claude Platform, the platform neither creates nor sends an EFS verification link to a customer it marked. The URL on screen is the Verification Portal link, which the Claude Console might display when a user profile is added or marked, and the platform doesn't need it for a customer it marked.